**When Group Policy restricts scripts**

At a regional retailer, Ahmed manages two groups of Windows PCs. On office machines Group Policy allows only signed scripts, and on store machines it turns scripts off. He wants both groups to see a budget note above the message box in Claude Desktop on third-party (3P).

The status line provides that text from a program set in `sessionStatusLine` (version 4.4212.0 or later), and each policy calls for a different approach.

For the office PCs, he can keep a `.ps1` script. He signs it with a certificate that each device trusts, and adds that certificate to each device's Trusted Publishers store.

For the store PCs, where scripts are turned off, he uses a `.cmd` or `.exe` file instead. A `.ps1` script that an execution policy blocks ends with code 1, and any code other than 0 hides the line.